**URL and headers for `MODEL:setPublisherModelConfig`**

`MODEL:setPublisherModelConfig` ends the Google URL that disables data retention and sharing for a Claude model during Enterprise Frontier Safeguards (EFS, beta) setup:

```bash
curl "https://HOST/v1beta1/projects/PROJECT_ID/locations/LOCATION/publishers/anthropic/models/MODEL:setPublisherModelConfig" \
  -H "Authorization: Bearer $(gcloud auth print-access-token)" \
  -H "content-type: application/json" \
  -d '{
    "publisherModelConfig": {
      "claudeFeatureConfig": {"advancedAiEnabled": false},
      "dataSharingEnabledProvider": "MODEL_PROVIDER_UNSPECIFIED"
    },
    "updateMask": "claudeFeatureConfig.advancedAiEnabled,dataSharingEnabledProvider"
  }'
```

The bearer token comes from the gcloud CLI, and the body is JSON. Fill `HOST` and `LOCATION` with the values of the endpoint you are changing, for example `aiplatform.us.rep.googleapis.com` and `us`. If you use the Cyber Verification Program, ask your Anthropic account team before running the command.